Wanting to compare answers side by side, a developer of a chess-coaching app plans to run the same agent on several Claude 5-series models and watch each one work live. The session event stream in Claude Managed Agents (beta, header `managed-agents-2026-04-01`) supports these 5-series IDs:

- Fable: `claude-fable-5`, `claude-fable-5-1`, `claude-fable-5-2`
- Mythos: `claude-mythos-5`, `claude-mythos-5-1`, `claude-mythos-5-2`
- Opus: `claude-opus-5`, `claude-opus-5-5`, `claude-opus-5-6`
- Sonnet: `claude-sonnet-5`, `claude-sonnet-5-5`, `claude-sonnet-5-6`
- Haiku: `claude-haiku-5-5`

The model `claude-mythos-preview` is supported too. The suffixes differ by family: Fable and Mythos use `-5-1` and `-5-2`, while Opus and Sonnet use `-5-5` and `-5-6`. The only 5-series Haiku on the list is `claude-haiku-5-5`, so the developer copies each ID exactly instead of building it from a pattern.